An airline's crew-rostering tool reaches Claude through Microsoft Foundry. Swap requests involve rest periods, qualifications and seniority, and the developer wants Claude to check those against one another before proposing a roster. He needs to know which interface to build on.

The answer is the Messages API. Thinking, the Claude Platform feature that lets Claude reason before it answers, is available on Microsoft Foundry for all models through the Messages API, and no other API is listed for it there. The same holds for Amazon Bedrock, Amazon Bedrock (bedrock-runtime) and Claude Models on Google Cloud (Google managed).

In the Messages API thinking is on by default; where a model has it off, he sets `thinking`. Thinking through Managed Agents is listed only for the Claude API, Claude Platform on AWS and Claude Models on Google Cloud (Anthropic managed).